Discounting unlevered free cash flow requires a rate that blends equity and debt. Cost of equity is weighted by the market value of equity over total value (E/V), and cost of debt, multiplied by (1 - Tax Rate), is weighted by the market value of debt over total value (D/V). Where current and target capital structures differ significantly, the target structure supplies the weights. The sum is the weighted average cost of capital (WACC), as defined in `valuation-methodologies.md` from Anthropic's initiating-coverage skill.